**`claude_code_runner_pool_session_queue_updated` (Compliance API activity)**

`claude_code_runner_pool_session_queue_updated` is an activity type returned by Anthropic's Compliance API activity feed, `GET /v1/compliance/activities`. It records an admin changing where a session stands in the queue of its self-hosted Claude Code runner pool. Three admin operations produce it: requeuing the session onto a different runner, dismissing the session from the queue, and re-admitting the session for another runner provisioning attempt. The `action` field says what changed about the queue state and takes one of four values: `"dismissed"`, `"provisioning_retried"`, `"requeued"` or `"unspecified"`.